"This account is not approved by your enterprise admin" is a message in standard Claude Desktop that appears when other accounts are blocked. It means the account isn't in an allowed organization, and the only thing the person can do is log out. A related message, "Restricted by your admin", concerns an organization in the menu: it means that organization isn't allowed.